A bakery owner with three shops runs her payroll through Paycor and already uses Claude to draft supplier emails and staff notices. She wonders whether she can get help with her HR and payroll questions in the same place, without switching to another tool each time.

The Claude plugin marketplace on claude.com lists a plugin for this case, called Paycor WISE Assistant. It brings WISE Assistant, Paycor's AI-powered assistant, into Claude. According to the listing, the assistant helps users do three kinds of things: complete common Paycor workflow tasks, find workforce insights, and answer HR and payroll questions. Her payroll questions fall under the third kind. To get it, she opens the Paycor WISE Assistant listing in the marketplace and selects the "Add to Claude" link, which opens in a new tab.